**Is there a way to get an Anthropic API key that belongs to me rather than to a workspace?**

Yes. Anthropic announced in its changelog that the Claude Console lets you create two kinds of API keys that are tied to an account. The first is a personal key, which belongs to you as a user. The second is a service account key, which belongs to a service account. The changelog entry is titled "You can now create personal and service account keys in the Console", and it lists the account type as API, so the change applies to API accounts. Both kinds are created in the Claude Console.